**Minimum PHP SDK version for Anthropic's Managed Agents examples? And why does it matter?**

Version 1.0.0 of `anthropic-ai/sdk`, or anything later. The reason is the `::with()` calls that build typed parameter objects. Before 1.0.0, most of them required a `type:` argument, and the Claude Managed Agents examples for PHP leave it out. This line is typical:

```php
BetaManagedAgentsWebSearchToolConfigParams::with(enabled: false)
```

It passes only `enabled`, with no `type:`, which is the 1.0.0+ style. On an older release, most calls of this kind need `type:` supplied as well, so the examples can't be used there as written. Upgrade to 1.0.0 or later before copying them.